**`managedMcpServers` entry for the local Microsoft 365 connector**

`managedMcpServers` holds the local Microsoft 365 connector's entry when Claude Desktop on 3P is configured directly through JSON or a plist. The entry sets `server` to `microsoft365`:

```json
{
  "name": "Microsoft 365",
  "server": "microsoft365",
  "tenantId": "DIRECTORY_TENANT_ID",
  "clientId": "APPLICATION_CLIENT_ID_FROM_STEP_1"
}
```

Replace the `tenantId` placeholder with the Directory (tenant) ID, and the `clientId` placeholder with the Application (client) ID of the Entra app registered for local mode. An entry that mixes `server` with `url`, `transport`, or `command` is rejected.